Diagnosing a custom tool call with no result starts from the session's state. On a self-hosted sandbox in the Claude Managed Agents beta, there are two causes to rule out: the call may need a tool confirmation from you, or no worker or client may be serving the tool the agent asked for. The signal that points to these causes is a session sitting `idle` with its stop reason set to `requires_action`.